**Worked example: file uploads and new chats since April 1**

An administrator wants a list of every file uploaded and every chat created in the organization from April 1, 2026 onward. The Compliance API Activity Feed, which logs authentication, chat, file, project, administrative, and platform events and lists the newest first, can answer this with two type filters and one time filter.

```bash
curl --fail-with-body -sS -G \
  "https://api.anthropic.com/v1/compliance/activities" \
  --data-urlencode "activity_types[]=claude_file_uploaded" \
  --data-urlencode "activity_types[]=claude_chat_created" \
  --data-urlencode "created_at.gte=2026-04-01T00:00:00Z" \
  -H "x-api-key: $ANTHROPIC_COMPLIANCE_ACCESS_KEY" \
  -H "anthropic-version: 2026-10-21"
```

The parameter `activity_types[]` appears twice because repeatable filters use array-bracket syntax and are passed once per value. The feed produces hundreds of distinct types, and these are two of them. The filters `actor_ids[]` and `organization_ids[]` follow the same pattern. The time window uses dotted sub-parameters of `created_at`: `created_at.gte` sets an inclusive lower bound here, and `created_at.gt`, `created_at.lte`, and `created_at.lt` are also available.

In each returned entry of `data`, the `type` field names the event, `created_at` gives its time, and the `actor` object says who acted. A `claude_chat_created` entry can include `claude_chat_id` and `claude_project_id`, alongside `id`, `organization_id`, and `organization_uuid`. The response also carries `has_more`, `first_id`, and `last_id`, which the administrator needs if the matches run past one page.

Suppose the administrator next wants one organization's sign-ins and sign-outs. Adding `organization_ids[]` is the wrong tool, since a request with that filter leaves out activities that belong to an account. The way to read those events is to call the feed with a key restricted to that organization.